**Documentation Style recommended by plugin-dev**

The plugin-dev command-development skill sets out a five-part style for documenting Claude Code slash commands. Text should be clear and concise, with no unnecessary words. It should use active voice: "Run the command" rather than "The command can be run". Terminology should stay consistent, with the same terms used throughout. Formatting should rely on headings, lists and code blocks. Finally, the writing should be accessible, which the skill defines as assuming the reader is a beginner.